New hires at a language-flashcard startup get their tools from an onboarding script. Its author, an organization admin, wants it to look up an existing credential for calling Claude and write the value into each newcomer's environment. What the lookup returns is partly hidden.

That result is expected. The Admin API's key management endpoints on Claude Platform, such as List API Keys and Retrieve API Key, return only a partly hidden hint of a Developer API key's secret, never the secret. To get a key, you create one on the API keys page in the Claude Console (`platform.claude.com/keys/api-keys`).

For a tool that only the newcomer runs, the newcomer chooses themselves under **Linked account**, which makes a personal key. Expiration is chosen at creation and can't be changed afterward. The SDK and the CLI read the key from `ANTHROPIC_API_KEY`.